`claude.ai/oncall` remains the place to change Claude Tag on-call, Claude's Slack incident-response feature on the Team and Enterprise plans, after setup is finished. Outside setup, two roles manage the on-call's Access bundle, which holds its connections, repositories, and skills. An Owner can edit the bundle in Give Claude access, set per-channel access, and change the monthly spend limit. A Claude Tag admin, on the Enterprise plan, can edit the bundle and set per-channel access.